# Design Note: Claude Organization Settings That Shape the Claude Slack App's Presence

Part of how the Claude app behaves in Slack under Claude Tag is decided in the Claude organization rather than by Slack members. Teams planning channel names and shared channels should account for these controls.

**Naming can bring Claude in.** A Claude organization Owner can define auto-join channel patterns. When a public channel is created or renamed and its name matches, Claude joins it. A channel-name prefix for on-call reaches further: once an Owner adds one, Claude also joins the matching public channels that already exist.

**Shared channels need to be turned on.** A Slack Connect channel is one shared with another company. Claude answers in such a channel only where an Owner or a Claude Tag admin of the Claude organization has enabled it, and there it works with limited access.

**Replies are not limited to mentions.** Claude responds when someone @-mentions it, and it may respond to other messages it judges warrant a reply. Members of a channel that Claude joined through a pattern can therefore see it answer a message that didn't mention it.

**The audit log doesn't record the reason.** When a pattern matches, Slack's audit log lists the join as the Claude app, with no inviter and no sign of which pattern applied. The entry looks the same when a member selects **Add to channel** or **Approve and post**, or picks a channel in a suggestion message, because the member's selection is also invisible in the log. A join that nobody can explain traces back to one of these selections or to a pattern; Claude has no other path for joining channels on its own.